**Q: How do I check that an incoming webhook really came from Zoom? I'm following the Zoom plugin for Claude and using Express.**

The `verifyZoomSignature` function in the Zoom plugin's "Meeting + Webhooks + OAuth Refresh Orchestration" guide recomputes the signature and compares it:

```ts
export function verifyZoomSignature(req: Request, secret: string): boolean {
  const ts = String(req.headers['x-zm-request-timestamp'] || '');
  const sig = String(req.headers['x-zm-signature'] || '');
  const rawBody = (req as any).rawBody || JSON.stringify(req.body);
  const msg = `v0:${ts}:${rawBody}`;
  const expected = `v0=${crypto.createHmac('sha256', secret).update(msg).digest('hex')}`;
  return sig === expected;
}
```

It joins `v0`, the `x-zm-request-timestamp` header and the body with colons, then takes an HMAC-SHA256 hex digest using the webhook secret. That digest, prefixed with `v0=`, must equal `x-zm-signature`. The body is `req.rawBody` when present, with `JSON.stringify(req.body)` as the fallback.